When a machine breaks down, most of the lost time usually goes into working out what is wrong rather than into fixing it. In terms of MTTR, the mean time to repair, diagnosis is typically the biggest component, and production is halted for every minute that diagnosis takes. This is the view set out in the evidence reference for breakdown-diagnosis, a skill in the Claude for Manufacturing plugin that Anthropic publishes in the GitHub repository anthropics/claude-plugins-official.